**Giving Claude Code access to a Windows file share**

To let Claude work with files on a network share from Windows, first map the share to a drive letter, and then start Claude Code with that drive passed to `--add-dir`, as in `claude --add-dir <path>`. Supplying the UNC form directly, for example `\\server\share`, doesn't work. Merely resolving a path like that can reach out to the server in its name, and for that reason Claude Code doesn't accept most network paths as working directories.